Every Monday, a script at a car-dealership chat vendor pulls Anthropic's whole file of qualifying companies and compares it row by row with last week's copy, just to learn whether anything moved. An ID comparison answers that question.

The file is the eligibility list that Claude Platform customers can match end customers against before offering zero data retention (ZDR). Each addition or removal of companies produces a new version with a different ID. To detect one, the script repeats the first request of the list's API download and compares the returned ID with the ID the vendor already holds.

A different ID means there is a new version. The vendor then downloads the new file and uses it for dealerships that aren't yet marked as eligible on their user profiles. Dealerships marked earlier keep their marks, which don't need to be sent again.